Once services have been deployed, an example agent in Anthropic's plugin-structure skill still has to confirm that the deployment succeeded. It reaches that confirmation as the last of four steps, after running smoke tests, validating service integration and checking performance metrics. This post-execution stage is the Verification phase of deployment-orchestrator, an agent defined in the sample Claude Code plugin `enterprise-devops`.